**A teammate downloaded the latest self-hosted Claude Managed Agents archive and wants to run `helm upgrade` from it to push a log-level change. It's only a config edit, so the chart version shouldn't matter, right?**

It matters. Unless your values set `image.tag` or `image.reference`, the chart deploys its own release's image. A newer archive can therefore upgrade your servers and your database without the backup that an upgrade calls for.

Use the archive of the release that is installed now, and run this from its top directory:

```bash
helm upgrade cma-server kubernetes/server/chart --namespace cma-server --wait
```

Add every values file and every `--set` value that your servers currently use to that command. Helm can drop any that you leave out, so passing only the file you edited isn't safe.